A `zoom` result never shows Claude a tab summary, no matter what tab report it carries. The same silence follows a result lacking a `text` block (a download event in the report lifts this one) and a result that lists zero tabs for a call made without `tab_id`. These are the three situations in which the Claude API's browser use tool (`browser_toolset_20260801`) accepts a `browser_state` block yet renders no `Tab Context` footer from it.